Automatic caching is a form of prompt caching on Claude Platform, the feature that reuses a cached prompt prefix from a recent request. It takes one top-level `cache_control` field. The cache breakpoint is placed on the last cacheable block, and it moves forward as the conversation grows.